**Q: After QC, my cells still seem to cluster by quality rather than by biology. Is that a reason to filter harder?**

Yes, it is one of three listed reasons. The scverse QC guidelines in the single-cell-rna-qc skill of Anthropic's bio-research plugin suggest considering more stringent filtering when downstream analysis shows quality-driven clustering, when high ambient RNA contamination is suspected, or when many low-quality cells appear in the QC visualizations. More stringent means a lower number of MADs. MAD is the median absolute deviation, and it sets the outlier bounds:

```
MAD = median(|X - median(X)|)
Outlier bounds = median ± n_MADs × MAD
```

Lowering `n_MADs` narrows those bounds, so more cells are flagged as outliers.